**Where the conversations are in a project that has no chats**

Looking for chats inside a project from the new projects experience won't turn them up in the Claude Compliance API. Unlike a classic Claude project, which is a bundle of chats, this kind is one continuing conversation in which Claude coordinates related work and gives each task its own thread, and what it contains are remote sessions. A Claude Enterprise organization can retrieve them by listing the project's sessions. Their number, capped at 5,000, appears in the field named `chats_count`.